Owners keep double-checking a skill, and eventually drop it, until they see it reproduce an answer they know is right. So Claude should rerun the owner's hand-worked case and show both outcomes, for example:

```
Ran it on June's file — the one you just did by hand.

Found the same 6 discrepancies, same amounts. It also flagged a 7th at USD 61
on the Meridian file that you skipped. Was that deliberate, or worth adding
to the rules?
```

The closing question surfaces a missing rule. Anthropic's Small Business plugin sets this out in the build-agent skill's `gotchas.md`, under "skipping the test run."